**Decommissioning an old build system this week. I went looking for how to delete its service account and issuer in Python. What's the call?**

The operation you want is `archive`. In the Anthropic Python SDK, both Workload Identity Federation (WIF) resources are retired by passing their ID: `svac_...` for the service account (the identity that federated tokens act as) and `fdis_...` for the federation issuer (the registered OIDC provider).

```python
import anthropic

client = anthropic.Anthropic()

account = client.organization.service_accounts.archive(
    "svac_01ABCDEFabcdef0123456789XY"
)
issuer = client.organization.federation.issuers.archive(
    "fdis_01ABCDEFabcdef0123456789XY"
)
print(account.archived_at, issuer.archived_at)
```

Each call returns the resource, which includes an `archived_at` field. These are Claude Admin API calls that need an `org:admin` OAuth token. Unset `ANTHROPIC_API_KEY` first, or the SDK uses that key in place of the token.